**I always test webhooks by pointing ngrok at my laptop. I assume that's the quick way to try Inference hooks too?**

That habit doesn't carry over. Reverse-tunnel hosts, including ngrok and similar tunnel services, are not supported as Inference hooks endpoints, because Anthropic's network policy blocks them. Inference hooks are the Claude Enterprise feature in which Anthropic calls your AI security server for allow or deny verdicts, and that server should be hosted on a domain you control. For an early test, deploy a small allow-everything server behind a TLS-terminating reverse proxy on your own host, expose it at a public `https://` URL, and have your administrator run **Test connection** against it.